**Using the Context7 plugin**

The Context7 plugin for Claude Code, maintained by Upstash, works automatically when the user asks about libraries. Its README gives three sample questions:

- "How do I set up authentication in Next.js 15?"
- "Show me React Server Components examples"
- "What's the Prisma syntax for relations?"

Each is an ordinary request about a library, phrased in plain language. Context7 is a service that fetches current documentation and code examples directly from source repositories.